A desktop music-production app opens the browser so the user can log in with Claude. The company's server catches the redirect, and the app asks the server every few seconds whether login has finished. The developer considers this safe because the server verifies `state`, the value tying the callback to the original request.

Sign in with Claude (beta) rules out this design. When an app waits for the result, the back end shouldn't receive the callback and relay the outcome, whether by polling or similar means.

A matching `state` says nothing about who approved. An attacker can start a sign-in, send the link to another person, and be signed in as that person as soon as they approve.

Finish the sign-in on the device where it began: the app itself receives the callback and checks `state` and `iss` (the issuer) there.